**Removing the last entry from `managedMcpServers` in Claude Desktop**

`managedMcpServers` holds an organization's managed MCP servers in Claude Desktop, and emptying it has a side effect. Once an administrator removes the last server from it, Code sessions again load the MCP servers that users define in Claude Code's own configuration. This matters when you move a managed server into a marketplace plugin so that it runs on an SSH host, since the server you move may be the last one.